Several budget officers at a city government belong to both the "Finance" and "Citywide" directory groups. Devon created a placement rule for each group in Claude for Government, yet the officers keep ending up in the citywide organization.

Rule order explains it. Provisioning rules, which match directory groups synced over SCIM, form an ordered list evaluated from top to bottom, and the first match wins. Sign-in rules, which run each time a person signs in, work the same way. Devon's "Citywide" rule sits higher, so it matches the officers first.

He should move the "Finance" rule above it. Adding a second "Finance" rule is not an option, because only one provisioning rule can exist per group, just as only one sign-in rule can exist for any given condition. Devon should also expect that reordering provisioning rules can move users who are already placed.